**Q: I saw a CockroachDB plugin in the Claude plugin marketplace. What is it actually for?**

The CockroachDB plugin for Claude Code connects Claude Code directly to your CockroachDB clusters so that you can do hands-on database work from a coding session. Its marketplace listing sums up the scope in four activities: exploring schemas, writing SQL, debugging queries and managing clusters. To cover that ground, the plugin bundles three core MCP tools (execute SQL, list schemas and list tables), a specialized DBA agent, 22+ structured skills, and safety hooks that validate SQL before it runs. You install it with `claude plugin install cockroachdb` and then supply your connection details through environment variables.